**`ant apply` refusals on unedited deployments**

`ant apply` in the Anthropic CLI can refuse a Claude Managed Agents deployment that nobody edited, for two reasons. Some versions before 2.18.0 read the `async_tools` field in the deployment's response as an edit, and updating to 2.18.0 or later fixes that. From 2.18.0, the command refuses a deployment that was paused or unpaused since its last apply, even when the server paused it after a failed run. That case needs `--force`. Each time, first have the user check that nobody made other changes to their resources, and add the flag only on their go-ahead.